`persist(cursor)` runs exactly once in the catch-up loop for the Compliance API Activity Feed, after the loop has ended. The loop collects the activities recorded since the last poll:

```text
cursor = stored_cursor
loop:
  page = GET /v1/compliance/activities?before_id={cursor}&limit=5000
  store(page.data)
  if page.first_id is not null:
    cursor = page.first_id
  if not page.has_more: break
persist(cursor)
```

Each pass stores the page's data, advances the in-memory cursor when `first_id` is not null, and exits when `has_more` is false.